**Q: A coworker told me the QuickBooks plugin in Claude is reserved for higher-tier plans. Is she right?**

She is mistaken about the plans. According to Anthropic's Claude changelog, the Intuit QuickBooks plugin is available on all plans, so no particular tier is required. The stated conditions concern location and platform instead: availability is in the US, and the plugin works on web and desktop. A US user on any Claude plan can therefore add Intuit QuickBooks from Plugins and use it in the web or desktop version of Claude for transactions, reconciliation, and bills.